**Q: If we configure Claude Desktop through MDM, do users need Anthropic accounts? And can we block api.anthropic.com?**

With MDM delivery for Claude Desktop on 3P (the desktop app on a third-party provider), users need no Anthropic account to sign in, and the app doesn't need `api.anthropic.com` to get its configuration. Check before you block that host, though, because other features can use it.

MDM has upkeep costs. Different settings for different groups require separate profiles, and every change means pushing an updated profile. If another team runs your MDM, agree with them on how quickly they can deploy one.